**GKE moved ahead of your sandbox migration: the first command**

If GKE is already at 1.37.2-gke.1325000 and some steps of the Agent Sandbox `v1beta1` move are still undone, your self-hosted Claude Managed Agents cluster needs recovery. Before choosing a repair, find out which Agent Sandbox API versions the cluster lists, since the right repair differs between seeing both versions and seeing only `v1beta1`. Every repair is followed by the migration check. The command that reveals the versions is `kubectl api-versions | grep agents.x-k8s.io`.